**Years of chats are too big to bring over**

Dolores, a grants analyst, has a long history of conversations and attached spreadsheets in Claude for Government Web, the web app. Her agency now uses Claude Desktop connected to Claude for Government, and she tries to copy that history over. The attempt ends with the message "Your export exceeds the import size limit."

The web app import in Claude Desktop is still the right tool, since it copies her conversations, their attached files, and the projects she created. The likely cause of the message is that she has more data than the import can bring over. Dolores should update Claude Desktop to version 4.29.0 or later, then run the import again. If the same message appears after the update, she contacts her administrator, who can ask Anthropic for help.